The fingerprint command prints the certificate authority (CA) fingerprint of a Claude Enterprise MCP tunnel install, and it opens the removal of one cluster or host. Its output shows which installs share a CA. Run it for every install of the tunnel and record each result, including stopped installs and installs that share a cluster or host. On Helm, use each install's own name and cluster context. On Docker Compose, work from each install's own deployment directory.